**Loading more than one plugin into an agent session**

An agent built with the Claude Agent SDK may need plugins (shareable Claude Code extensions) that sit in separate folders on disk. One configuration covers them all: each folder gets its own entry, giving its local path and a `type` field. Only one `type` value is accepted, `"local"`. These entries go in the `plugins` option, shown here in Python:

```python
ClaudeAgentOptions(
    plugins=[
        {"type": "local", "path": "./my-plugin"},
        {"type": "local", "path": "/absolute/path/to/another-plugin"},
    ]
)
```